A GitHub repository that a colleague adds to a Claude Tag Bundle in claude.ai can disappear when your script runs. If the script read a list before that addition and then sends the list back, the new entry is left out and gets removed. The other list, if unsent, stays as it was. This follows from the replace behavior of the Bundle repositories update in the Claude Tag API, a beta for Claude Enterprise organizations only.